**What does the first number in the package version tell me?**

*New to NuGet. With the Anthropic C# SDK at something like 13.0.0, does the "13" mean anything beyond "big release"?*

It does: that first number, the major version, determines which Claude API version your requests use. Each major version of the `Anthropic` package uses the API version that was current at the time that major was released. Major 13 is an example, since 13.0.0 is the first release to use `2026-10-21`.

The link also tells you how to move forward. A C# application adopts a new Claude API version by upgrading to a new major version of the SDK, so treat a change in that first number as a possible change of API version too.